Setting up a Slack channel through the beta Claude Tag API involves sending the Claude Tag settings for that channel in the request. Two rules govern them: any setting the request omits is simply not set, while one that the request passes as null gets cleared. The object that carries these setup-time settings is named `BetaClaudeTagSettingsCreate`.